# Why the stream opens first in an `ant` session loop

A Managed Agents session reports its progress as events, such as agent messages and status changes. The Anthropic CLI, `ant`, follows those events with `ant beta:sessions:events stream`. That command delivers only the events emitted after the stream opens. If a script sends its first user message (the kickoff) with `ant beta:sessions:events send` and subscribes afterwards, the events produced in the gap never reach it. The remedy is called stream-before-send: open the stream, then send.

A shell needs some way to keep the stream running while the send command executes. Process substitution provides it by attaching the stream's output to a file descriptor whose number is stored in a variable:

```sh
exec {stream}< <(ant beta:sessions:events stream --session-id "$SID" \
  --transform '{type,text:content.#(type=="text").text,err:error.message}' --format jsonl)
sleep 1
```

Here `$SID` holds the session ID. The `--transform` flag takes a GJSON path, and this one reduces each event to three fields: `type`, `text` (from the event's text content block) and `err` (from `error.message`). With `--format jsonl`, every event arrives as one line of JSON.

The `sleep 1` covers a second gap. Starting the command and being connected are different moments, and `ant` prints nothing when the connection is made, so the script has no signal to wait for. A message sent immediately can still produce events that are missed, and the pause gives the stream time to connect.

After the pause, the script sends its message, reads one event per line with `while IFS= read -r -u "$stream" event; do ... done`, and finally releases the descriptor with `exec {stream}<&-`. The whole pattern requires `ant` 2.14.1 or later, plus `jq` for reading the fields.